Daniel writes a newsletter on developer tools and is profiling four people active in the Model Context Protocol (MCP) project. One maintains an SDK, one is a Core Maintainer, one is a Community Moderator and one holds the Member role. His draft lumps them all together as "the body that steers MCP", and his editor asks him to check.

The accurate term is the MCP Steering Group, and it has a fixed composition: Maintainers, Core Maintainers and Lead Maintainers together. Maintainers look after specific areas, Core Maintainers guide overall direction, and Lead Maintainers make final decisions. The Member and Community Moderator roles, defined in the project's Contributor Ladder, sit outside the Steering Group. Daniel corrects the draft so that only the SDK Maintainer and the Core Maintainer are described as belonging to it.